**With plain npm I can install from a git address or a local folder. Can I put those in `package` for a Claude Code plugin's npm source?**

No. Claude Code checks the `package` value of an `npm` plugin source before it fetches anything, and it refuses git addresses, folder or `file:` paths, and `npm:` aliases. The install fails with a message that names the value and the reason.

Each refused form has a replacement in `marketplace.json`:

- For a git repository, use a `github`, `url`, or `git-subdir` plugin source.
- For a folder inside the marketplace, use a relative path, as shown below.
- For an alias, write the package's own name.

```json
{ "name": "formatter", "source": { "source": "github", "repo": "your-org/formatter" } }
```

```json
{ "name": "formatter", "source": "./plugins/formatter" }
```